Before writing any code for a restaurant group's headcount report, a developer wants to see raw member data from the group's Claude Enterprise (claude.ai) organization. Out of habit she starts typing a bearer-token header, then stops to check what the Admin API expects.

User management endpoints for a Claude Enterprise organization require an Enterprise Admin API key carrying the scope that matches the request. Listing members is a member `GET`, for which `read:members` is the matching scope. In cURL the key goes in the `x-api-key` header, and the `anthropic-version` header is sent with it:

```bash
curl https://api.anthropic.com/v1/organizations/users \
  -H "x-api-key: $ANTHROPIC_API_KEY" \
  -H "anthropic-version: $ANTHROPIC_VERSION"
```

Here `ANTHROPIC_API_KEY` holds the Enterprise Admin API key and `ANTHROPIC_VERSION` is her own shell variable for the API version. The SDK and the `ant` CLI send both headers automatically.